**I thought anything Claude says to the user is a `text` block. Is that also true for what Sonnet 5.5 writes between tool calls?**

Not always. Between tool calls, Claude Sonnet 5.5 writes user-facing notes on what it just found and what it's doing next, and the length of a note determines its block type. A short remark arrives as `text`. Anything longer than a sentence or two arrives as a progress-update `thinking` block.

At the default `thinking.display`, a progress-update block's text is empty. So a brief "checking the config now" shows up in a client that renders only `text` blocks, while a longer note about the findings doesn't, and a long agentic turn can look silent.